**Credential vaults** is the area to review last in the Claude Console's Create session dialog box when a Claude Managed Agents session uses an MCP server behind an MCP tunnel (Claude Platform, research preview). Remove each vault the session has no use for. If any vault is left, select the checkbox confirming you are authorized to use it, and then click **Create session**. Once the session opens, ask the agent to use one of the server's tools. A working connection shows a tool call and then its result.